# Troubleshooting Guide: Zoom Video SDK Command Channel on Linux

Three command-channel problems are listed in the Linux troubleshooting notes of the Zoom plugin, found under `partner-built/zoom-plugin` in `anthropics/knowledge-work-plugins`. The command channel is the Zoom Video SDK feature for exchanging custom messages between participants, and `sendCommand` is the method that sends them. Match the symptom to one of the cases below.

**Are commands not being received?** The notes attribute this to a channel that has not connected yet. Hold every send until the callback `onCommandChannelConnectResult(true)` has fired:

```cpp
void onCommandChannelConnectResult(bool isSuccess) override {
    if (isSuccess) {
        // NOW safe to send commands
    }
}
```

**Does `sendCommand` return error 2?** Code 2 is `Internal_Error`, and it appears when the SDK is called from a background thread. Schedule the call on the GLib main thread with `g_idle_add()` instead of calling `sendCommand()` from the worker thread.

**Does a send to one particular user fail?** A targeted send takes a pointer to that user, and the pointer may be stale if the user has disconnected. The notes recommend switching to a broadcast, which they describe as more reliable:

```cpp
// More reliable — broadcast to all
cmdChannel->sendCommand(nullptr, msg.c_str());

// Risky — user pointer may be stale
cmdChannel->sendCommand(userPtr, msg.c_str());
```

Each case concerns a different aspect of the call. The first is about when a command is sent, the second about which thread sends it, and the third about which recipient argument it uses.